# Questions about multi-repository and multi-branch work in Claude Code

The answers describe version 2.1.352, released December 17, 2026.

**I added a second repository with `/add-dir`. Where are its changes?**
Open `/diff`. The release added tabs for the repositories in a session, and one attached through `/add-dir` is among them.

**My session starts in a parent folder containing several repositories. Does `/diff` handle that?**
Yes. Support for sessions started in such a folder arrived in this version.

**Why does `EnterWorktree` refuse my submodule on a self-hosted runner?**
This was a breaking change that applies with workspace trust. The tool began rejecting submodules, and also any repository the session didn't start with. You can change directory with `cd`, or have your wrapper pass `--add-dir <path>`.

**Can one review cover a branch and everything it is stacked on?**
Run `/code-review --stack`. It reviews them together and organizes findings by branch. Include `--comment` and every finding is posted on the pull request for its own branch:

```
/code-review --stack --comment
```

**One of my projects is written in Rust and calls the Claude API. What will Claude write?**
Rust was added to the `/claude-api` skill. In a Rust project, Claude began using the Anthropic SDK for Rust, where it had earlier suggested cURL.